Stefan administers Claude Desktop for a retail chain with a split setup: a small MDM (device management) profile on each device, and other values returned from a bootstrap server. After he added update controls to the profile, some of his server-delivered values seemed to stop applying.

This follows from how Claude Desktop protects its update keys. When an MDM profile contains only app-behavior keys, the app ignores user or server values that could undo `disableAutoUpdates` (blocks auto-updates), `installedUpdateEnforcementHours` (wait before restarting for an installed version), `autoUpdaterEnforcementHours` (hours before a downloaded update force-installs) or `autoUpdaterIdleRestartHours` (hold while a Claude window is in front).

The fix is placement. Any such values that Stefan uses must be set in the MDM profile itself, instead of being left to the server or to users.